**`citations` and `cache_control` on one Claude document block**

`citations` and `cache_control` are set side by side on the same `document` block to combine citations with prompt caching in the Claude Messages API. The first enables references to the document, and the second caches its content. A `text` block with the question follows. The example uses the Python SDK and `claude-opus-5-6`:

```python
client = anthropic.Anthropic()

long_document = (
    "This is a very long document with thousands of words..." + " ... " * 1000
)

response = client.messages.create(
    model="claude-opus-5-6",
    max_tokens=1024,
    messages=[
        {
            "role": "user",
            "content": [
                {
                    "type": "document",
                    "source": {
                        "type": "text",
                        "media_type": "text/plain",
                        "data": long_document,
                    },
                    "citations": {"enabled": True},
                    "cache_control": {"type": "ephemeral"},
                },
                {
                    "type": "text",
                    "text": "What does this document say about API features?",
                },
            ],
        }
    ],
)
```